**The Anthropic PHP SDK uses names like `vaultID`, so I wrote `accessToken` and `mcpServerUrl` inside the `auth` array of my Managed Agents credential. That's the convention, right?**

Only for the method's own arguments. In Claude Managed Agents, a vault stores MCP server credentials, and you add one with `$client->beta->vaults->credentials->create`. Its named arguments are camelCase (`vaultID`, `displayName`), but the keys inside the `auth` array are snake_case: `mcp_server_url`, `access_token` and `expires_at`.

```php
$credential = $client->beta->vaults->credentials->create(
    vaultID: $vault->id,
    displayName: "Alice's Slack",
    auth: [
        'type' => 'mcp_oauth',
        'mcp_server_url' => 'https://mcp.slack.com/mcp',
        'access_token' => 'xoxp-...',
        'expires_at' => '2026-04-15T00:00:00Z',
        'refresh' => [
            'token_endpoint' => 'https://slack.com/api/oauth.v2.access',
            'client_id' => '1234567890.0987654321',
            'scope' => 'channels:read chat:write',
            'refresh_token' => 'xoxe-1-...',
            'token_endpoint_auth' => [
                'type' => 'client_secret_post',
                'client_secret' => 'abc123...',
            ],
        ],
    ],
);
```

Rename your two keys to `access_token` and `mcp_server_url`. The nested `refresh` keys are snake_case as well.